`BetaOrganizationTunnelCertificate` is the object returned by the Claude Admin API's deprecated, beta Create Tunnel Certificate endpoint for MCP tunnels. It has seven fields: `type`, which is always `"tunnel_certificate"`; `id`, the certificate's own ID; `archived_at`; `created_at`; `expires_at`; `fingerprint`; and `tunnel_id`, the Tunnel that the certificate is registered against. An example 200 response:

```json
{
  "id": "tcrt_01JmWq4ZxnBvR7tKpY2sLdH9",
  "archived_at": "2024-11-01T23:59:27.427722Z",
  "created_at": "2024-10-30T23:58:27.427722Z",
  "expires_at": "2024-10-30T23:58:27.427722Z",
  "fingerprint": "9f86d081884c7d659a2feaa0c55ad015a3bf4f1b2b0b822cd15d6c15b0f00a08",
  "tunnel_id": "tnl_01Hx9Kp2RtQvMn3sWbYdLcF8",
  "type": "tunnel_certificate"
}
```